**Q: How can I tell which piece of content an Access Transparency event refers to? And can I get its conversation ID?**

Look at `resource_details` on the `anthropic_access` activity, the record on the Compliance API Activity Feed of a view by Anthropic personnel:

```json
{ "type": "message", "id": "msg_1234ABCD" }
```

`resource_details.id` identifies the accessed content and is a string or null. `resource_details.type` is an enum whose only current value is `message`, though it's extensible, so future resource types can be added.

The conversation ID isn't available there yet. `resource_details.parent` is meant for the content's parent, such as the conversation containing a message, but it is `null` or omitted until resources with parents are supported. A parser should accept both forms.